**Do I have to export lost deals to a spreadsheet and paste them into Claude before it can build competitor battlecards?**

No, not if you connect your CRM. With a CRM such as HubSpot or Salesforce connected to Claude, Claude can pull your closed-lost deals automatically while it builds battlecards, the per-competitor sheets of talk tracks, objection scripts and positioning that sales reps use.

After connecting, say which deals you want in your prompt, for instance the closed-lost deals from the last 6 months where certain names appear in the competitor field. Claude retrieves those deals and reads the notes to find patterns for each competitor.